**`snapshot` before Claude Code v2.1.268**

`snapshot` is the Claude Agent SDK field that controls whether Claude Code records a session's system prompt and reuses it. Before Claude Code v2.1.268, it had no effect in sessions that don't fetch feature flags. That group includes sessions on Amazon Bedrock, Google Cloud's Agent Platform, and Microsoft Foundry. In those earlier versions, such sessions rebuilt the system prompt on every request.